**If I switch off an Anthropic organization webhook endpoint for a week, the backlog gets flushed when I switch it on again, right?**

No backlog exists. Anthropic skips events for a disabled endpoint and never sends them afterward.

In the organization webhooks beta on the Claude API, the endpoint's `state` field is the switch. To stop deliveries, send this body to `POST /v1/organizations/webhooks/{webhook_endpoint_id}` with the `anthropic-beta: webhooks-2026-10-07` header:

```json
{ "state": "disabled" }
```

Deleting the endpoint stops deliveries too. To resume, send `"state": "enabled"` in another update, which also works when Anthropic was the one that disabled the endpoint.

Once it's back on, catch up on the week you missed by checking the resources directly: your encryption keys, customer-owned storage buckets, or user profiles, depending on which event groups you use.